Before a Monday meeting, a paralegal needs to find every open dispute with a shipping vendor, write up where each one stands, and check what the department's own guidance says on a related point. He would like to ask in ordinary words and stay in one window.

If his department runs on LawVu, a platform for in-house legal teams, its Claude marketplace listing covers all three jobs. The listing says that the integration connects Claude to the operational data a legal team relies on every day. Users can search and retrieve matters and contracts in natural language, generate status summaries and reports, and retrieve answers grounded in their internal legal knowledge base. LawVu states that all of this happens without leaving Claude, so the paralegal can do the lookup, the summary and the guidance question in the same place.